Dreams sit within the Managed Agents API, which is where the Claude API offers them. Their status is research preview, and they work with select models. A dream takes an existing memory store plus 1 to 100 past sessions and produces a new, reorganized store while leaving the input unmodified. Two beta headers are listed as required for the feature, namely `managed-agents-2026-04-01` and `dreaming-2026-04-21`. Access to the preview is requested at https://claude.com/form/claude-managed-agents.